**Q: After a compaction summary I prune leftover tool calls from my history. Is that safe with preserved thinking and async tools?**

Not for every call. Preserved thinking on the Claude Messages API applies a prefix check to the earlier conversation, and pruning can fail it. After a compaction summary, the risky targets are an async call that was still running at that point and that call's latest result before it. Dropping or editing either one can fail the check.

A related risk exists without compaction: editing a result that comes before a response with a thinking block can also fail the prefix check. Appending is different, since running results and late results added at the end of the conversation pass.

What follows a failed prefix check depends on the model, so don't assume one outcome across Claude models.